Activity logging on Claude Platform on AWS comes with a recommendation from Anthropic: log on a rolling basis that spans at least 30 days. The logs serve two purposes, which are understanding how your organization uses Claude and investigating issues. Thirty days is the recommended minimum, so a longer rolling window also fits the advice. Claude Platform on AWS is the Anthropic-operated platform reached through your AWS account.